A graduate student writing a thesis chapter knows the question he wants to ask about an economy but has no idea what the matching dataset is called. He also worries about building a whole argument on the wrong numbers and only finding out at his defense.

Macrobond Assist, a plugin listed in the Claude marketplace that connects Claude to macroeconomic time series, is described as working from exactly that starting point. Its listing says the user describes what they want to investigate in plain language. Macrobond Assist then does three things: it finds the relevant data, it shows where the data comes from, and it charts the data.

The stated purpose of those steps is to let the user check that it is the right data before using it. The student would write out his question in ordinary words, read the origin shown, look over the chart, and only then decide whether to use the series.